"My handler for approval prompts never fires," Aiko told a colleague. She maintains a TypeScript chat bridge for her lab's Claude Code sessions, and ordinary messages flow fine in both directions.

A likely gap is the opt-in. Her bridge is a channel, an MCP server that pushes events into Claude Code, and Claude Code forwards permission prompts only when the server declares the permission capability. It goes next to `claude/channel` under `experimental` in the `Server` constructor from `@modelcontextprotocol/sdk`:

```ts
capabilities: {
  experimental: {
    'claude/channel': {},
    'claude/channel/permission': {},  // opt in to permission relay
  },
  tools: {},
},
```

Permission relay also requires opting the server in with `--channels` or the development flag. Aiko should add the entry only because her bridge authenticates senders, since anyone able to reply can approve or deny tool use. Channels are a research preview that Team and Enterprise organizations must explicitly enable.